An engineer at an event-ticketing company has pointed a self-hosted Claude Managed Agents server at an external secret manager, and is about to write its access permissions by hand. She wants the server to reach its own secrets without reaching the others that the company keeps there.

The intended setup is one identity for the server, confined to its prefix, the reserved name prefix set in `secret_store`. The release archive's `iam/` directory ships a file for each manager:

* **AWS Secrets Manager:** replace the placeholders in `aws-secrets-manager-policy.json`, then attach the policy to the identity that the server runs as.
* **HashiCorp Vault:** replace the placeholders in `hashicorp-vault-policy.hcl` and attach that policy to the server's identity.
* **Google Cloud Secret Manager:** run the commands found in the comments of `gcp-secret-manager-role.yaml`.

After any policy change, `cma-server validate-store` checks the result by creating, reading and deleting a test secret under the prefix.